Channel replacement for the Terraform resource `anthropic_beta_claude_tag_slack_channel` takes three applies:

1. Set `deletion_protection = false`, and add `enabled = false` if Claude is on in the old channel.
2. Put the new channel's IDs in `slack`.
3. Set `deletion_protection = true` and the `enabled` value the new channel needs.

When the first apply sets `enabled = false`, Claude is off in the new channel between the second and third applies. The Claude Tag API is in beta for Claude Enterprise organizations only.